**Q: I'm new to Zoom Phone webhooks and keep seeing three similar names for the deletion event. How do they relate?**

They are successive names for the event. The webhook migration map in the phone skill of the Zoom plugin, a partner-built Claude plugin in the anthropics/knowledge-work-plugins repository, shows each listed event's name changing in two steps. The name begins with `call_log`, moves to `call_history`, and then moves to `call_element`. For the deletion event, the chain is:

```
phone.call_log_deleted -> phone.call_history_deleted -> phone.call_element_deleted
```

The caller and callee completion events in the map follow the same two-step pattern. The plugin's notes, citing a timeline extracted from the docs, put full deprecation of the legacy Call Log webhooks (v1) at May 2026.